On her first week at a logistics company, Amara runs the Claude Code installer from her office laptop. It sits there without progress, and a second attempt simply fails. The same steps worked at home.

When the Claude Code installer hangs or fails behind a corporate network, the likely reason is that the download host, `storage.googleapis.com`, is blocked. Amara should set her company's proxy first and only then re-run the installer:

```bash
export HTTPS_PROXY=http://proxy.example.com:port
```

The host name and port in that line are placeholders, to be replaced with her company's real proxy address. The order matters, because the variable has to be set before the installer is started again.

If setting a proxy is not possible for her, the fallback is to ask the company's IT team for the offline package.